**Telling someone else how to install a Claude Code mod**

Sharing a mod, meaning a plugin that modifies deeper Claude Code behavior, requires an install instruction that another person can follow. As of Claude Code 2.1.290 (October 5, 2026), Claude supplied that instruction as a single command and put it in a README's install section. The improvement was made to the built-in skill named `plugin-authoring`.